**`pg.Pool` sizing and retention for the Postgres `SessionStore`**

The `pg.Pool` used by the TypeScript Claude Agent SDK's reference Postgres `SessionStore` adapter, which stores session transcripts, should be sized for the number of concurrent sessions you expect. Don't share it with request-handler code that holds connections. The adapter's table grows unbounded, so add a retention job with a cutoff of your choosing, along these lines:

```sql
DELETE WHERE created_at < ...
```